A person with a question about their Claude for Education plan account has a recommended place to take it. The account is associated with a university's Claude for Education partnership, and Anthropic directs such questions to people at that institution. Users are encouraged to contact their university's administrator(s).